**I created an Admin API key in the Console, but it gets refused when I add an OpenTelemetry destination. Isn't that exactly the key for admin work?**

It doesn't work for this job. On the Claude API, changes to telemetry destinations (the records that tell the API which OTLP endpoint receives your spans and how to authenticate there) never accept a Console Admin API key. Swapping in a different API key usually won't help either, because other API keys are refused by default.

Two kinds of admin credentials do work with the Admin API here. You can sign in to the CLI as an admin, or you can use an `org:admin` token issued for a service account that holds the admin role.